The file at `CLAUDE_ENV_FILE`, where Claude Code hooks such as SessionStart persist environment variables, is treated as shell code by Bash commands. Each Bash command runs the file's contents before the command itself, so a line can use anything Bash evaluates. The `$PATH` reference below is one example:

```bash
echo 'export PATH="$PATH:./node_modules/.bin"' >> "$CLAUDE_ENV_FILE"
```

PowerShell never runs the file, and a line with an unescaped `$PATH` like this one leaves PowerShell commands with none of the variables.